An advisor opens a fresh session to review a retired couple's portfolio and wonders how Claude will know which of her firm's systems it can reach. The portfolio-rebalance-review skill in Anthropic's Claude for Financial Advisors plugin tells Claude that its own tools decide this. A system counts as connected and callable when its tools appear in Claude's tool list or come back from a `ToolSearch` run on the system's own name.

Some sessions offer `ToolSearch`, and there a system's tools can be held back until the search loads them. The skill therefore has Claude search by name for every system the review reads whose tools aren't already listed, and that includes the analytics platform. In a session without `ToolSearch`, nothing is held back, so the tool list is every tool Claude has.